An alert fires in a meeting-notes assistant on Claude Fable 5.2: HTTP 400, although no generation request was ever sent. The app measures every conversation first to decide whether to shorten it, and that measuring call is the one failing.

This is expected behavior on the Claude API. `/v1/messages/count_tokens` applies the preserved-thinking conversation check to replayed thinking blocks, verifying that the system prompt, tools and earlier messages match what produced each block. When `thinking.block_binding.prefix_mismatch_behavior` is "error", a failing block draws the same 400 that `/v1/messages` returns, with the `anthropic-thinking-prefix-mismatch` diagnosis header when that is present. The header is unpublished, so never depend on it. The text begins like this:

```text
messages.7.content.0: Invalid `signature` in `thinking` block. The block is bound to a different conversation.
```

An app that counts before each request meets the failure at the counting call first. The cause is an edit to the history.